**Do I need to run workers myself on self-hosted Claude Managed Agents?**

*We're self-hosting, so I assume I have to stand up workers. I was planning to launch them from webhooks. Sound right?*

Both parts need adjusting. Running your own workers, the processes that execute an agent's tools, is optional. The quickstart stack creates an environment and runs its workers, and the Kubernetes Helm charts do likewise. If those cover your needs, there's nothing more to deploy.

Should you want your own, run them as you would for self-hosted sandboxes, with the same `ant beta:worker` commands and SDK workers. Webhook-triggered workers are the one exception: a self-hosted Claude Managed Agents server sends no webhooks, so that plan won't work.